Marisol, a home baker, is buying a new Android phone. For months she has tallied sourdough orders in a small counter on her home screen, which she got by asking Claude for it in a chat. She assumes the tally will arrive with her phone backup.

It won't. The counter is a home screen widget made with Claude for Android, a feature in beta on the Pro, Max, and Ultra plans. Counts, lists, and other entries in such a widget are saved only on the device where they were entered. They don't sync to other devices, and they aren't in backups. Moving to a new phone loses them, and so does deleting the widget or its artifact, the item listed under Artifacts in the Claude app. Marisol should copy her numbers somewhere else before she switches phones or deletes anything.